A concert-venue seating app has a PHP backend and a TypeScript worker, both calling the Claude API. On a machine with a saved login profile and Workload Identity Federation environment variables, the developer notices that the older worker picks the profile while the freshly updated backend picks federation.

SDK versions account for the gap. Current Anthropic SDKs resolve credentials in the same order as the `ant` CLI, without its platform steps: API key, auth token, named profile, federation variables, then the active or default profile on disk.

Older releases differ. Python before 2.0, TypeScript before 1.0 and PHP before 1.0 try the active profile before federation. TypeScript before 1.0 also tries a `default` profile ahead of it. Moving the worker to TypeScript SDK 1.0 or later puts federation ahead of those on-disk profiles, matching the backend.